**Preferring a refusal over a substitute model**

Some teams would rather see a turn end in a refusal than have a Claude model they didn't name answer a request that a safety classifier declined. In self-hosted Claude Managed Agents, that is what `bedrock`, `vertex`, `foundry`, and `gateway` do already. To get the same result on `anthropic`, set `inference.model_fallback` to `false`, then apply the change. No other provider accepts the setting, which means it must be removed ahead of any provider switch.